Breaking project activity out per member or per RBAC group adds fields to the rows that Get Chat Project Usage returns. This beta Claude API endpoint serves Claude Enterprise organizations and needs an API key with the `read:analytics` scope. The `group_by[]` query parameter controls the breakout, and without the matching grouping the identifier field is absent from the rows. A breakout by member adds `user_id`, and a breakout by group adds `rbac_group_id`. The group's display name, which is null when the group was deleted or the name could not be resolved, appears in `rbac_group_name`.